**How to get started with Claude Code self-hosted environments**

Self-hosted environments let Claude Code sessions run on infrastructure your organization owns. The steps below follow the conditions Anthropic stated when it announced the feature on Aug 6, 2026.

1. **Confirm your plan.** At announcement, the feature was in public beta for Team and Enterprise plans.

2. **Check whether you use zero data retention.** Organizations using zero data retention could not use self-hosted environments at that time. If that describes your organization, the terms of Aug 6, 2026 ruled the feature out.

3. **Decide whether you need it, and name an owner.** According to Anthropic, self-hosting is meant for teams whose network, tooling, or compliance requirements call for it. Anthropic also says it needs a team to own setup and upkeep, so settle who that team is before going further.

4. **Open the admin page.** Setup begins in admin settings, under **Manage self-hosted environments**. Expect to take this step deliberately, because self-hosted environments were announced as off by default.

5. **Start a session as usual.** The web, mobile, desktop, and routines all remain starting points for Claude Code sessions. What self-hosting changes is the place where a session runs once it has been started.